**Conveying an idea without waiting for IT**

Getting an idea built at a university can mean waiting for an IT team to implement it. One employee described no longer having to wait, being able to convey the idea directly and so "make my vision happen." That remark about working with Claude came from a Syracuse University staff member and appears in the customer case study that Anthropic published about the school's campus-wide rollout.